Helen manages staff accounts at a regional publisher. Older internal tools check passwords against an LDAP directory, a few vendors connect over SAML, and newer apps use Microsoft Entra ID. The engineering lead wants Claude Code tied to company accounts and asks which system to use.

The Claude apps gateway provides that link. It is a self-hosted service that signs developers in through a corporate identity provider (IdP) so that they hold no API keys or cloud credentials. It requires an OpenID Connect (OIDC) identity provider. Okta, Microsoft Entra ID, Google Workspace, Keycloak and Dex all qualify, as does any other OIDC-compliant IdP, such as PingFederate.

SAML and LDAP aren't supported, which rules out the directory and the SAML connections. Helen should create the gateway's OIDC web application in Entra ID.